`always_ask` is the permission policy in Claude Managed Agents (beta) that holds every call to a tool until you approve it, which makes it the setting for any tool whose calls a person has to review first. The `auto` policy cannot fill that role. Under `auto` the server may allow a call by itself, no human sees that call before it runs, and what the call does might not be reversible.

```python
{"name": "bash", "permission_policy": {"type": "always_ask"}}
```

This Python `configs` entry puts the agent toolset's `bash` tool behind approval.